"Which copy is the real one?" is a weekly question on a hotel booking team. Their agent's procedures for refunds and overbooking live in the codebase, where they get reviewed, but a deploy script also uploads them as skills, and the two sets drift apart whenever the script is skipped.

Claude Managed Agents has an option for teams in this position: skills loaded from a GitHub repository instead of uploaded. The codebase becomes the place the skills come from, so the team no longer has a separate uploaded copy to keep aligned.

To use it, the team keeps the skills in `.claude/skills` at the root of the repository that the session works with. Discovery happens at session start, meaning each new session, a single run of the stored agent, finds the skills in that directory as it begins.